The working folder for a competitive teardown in Claude Cowork is a single folder on the user's machine that holds the files for the task. Into it go competitor flow screenshots, the competitors' help-center PDFs, the user's own current screens and the heuristic rubric. The user then gives Claude access to the folder in the Claude desktop app. Claude reads its inputs from the folder and writes the scored teardown back to the same place.